**Counting declines in a beta Messages API turn**

Each time a model runs in the current turn, declines, and hands over to a fallback model, the Claude API's beta Messages endpoint (`POST /v1/messages`) records that hop with its own marker in `content`. Two such handovers produce two markers, and a turn in which no earlier model ran and declined produces none. The marker is the content block with `type: "fallback"`, whose object name is `BetaFallbackBlock`.